Reviewing a pull request, a tech lead sees that a teammate generates login tokens in browser code, with a private credential pasted in. The zoom-cobrowse-sdk skill in the partner-built Zoom plugin (anthropics/knowledge-work-plugins) flags this as critical for the Zoom Cobrowse SDK: the SDK Secret must stay server-side, and the skill notes that developers often embed it in frontend code by accident. The SDK Key is safe to expose, since it is embedded in the CDN URL. The SDK Secret must never be exposed and is used for signing JWTs on the server.

```javascript
// WRONG - Secret exposed in frontend
const jwt = signJWT(payload, 'YOUR_SDK_SECRET');

// CORRECT - Secret stays on server
const response = await fetch('/api/token', {
  method: 'POST',
  body: JSON.stringify({ role: 1, userId, userName })
});
const { token } = await response.json();
```

The fix is to move signing to a server endpoint such as `/api/token` and have the page fetch the finished token.